**How many tool calls will a Claude task take?**

A Claude API program does not have to answer that question up front. How many rounds occur depends on how `claude-opus-5-6` divides the work: one round of tool use may be enough, or several may follow each other. Instead of hardcoding a count, check each response to see whether another tool run is being requested, and repeat if it is. The field to check is `stop_reason`. Looping in Python while `response.stop_reason == "tool_use"` covers the one-pass case and the multi-pass case with the same code, a pattern called the agentic loop.